`client.messages.batches.results(batch.id)` retrieves the results of a Message Batch, a group of Messages API requests submitted together, in the Anthropic TypeScript SDK. Use it once the batch has been processed, which `.processing_status === 'ended'` indicates. The results are iterated with `for await`, and an entry whose `result.type` is `"succeeded"` carries the message:

```typescript
const results = await client.messages.batches.results(batch.id);
for await (const entry of results) {
  if (entry.result.type === "succeeded") {
    console.log(entry.result.message.content);
  }
}
```